At a chain of veterinary clinics, the platform team has a Rust command-line tool for its housekeeping chores. The tool already sends messages to Claude. Now the team wants it to handle administrative calls to Anthropic as well, and someone has started wiring those up with the client's general-purpose `get()` and `post()` methods.

Those methods exist for endpoints that the Anthropic Rust SDK has no method for. The Admin API is not such a case, because the SDK supports it through an optional Cargo feature, a switch that adds a part of the `anthropic` crate to the build. The feature is named `admin`:

```bash
cargo add anthropic --features admin
```

With `admin` turned on, the crate includes the Admin API. The SDK's reference is at https://docs.rs/anthropic. The Rust SDK is in beta, so minor releases before version 1.0 can include breaking changes.